Anjali, a cloud engineer for a regional grocery chain, has just finished a key setup for her organization on the Claude API. Before telling her team that it is done, she wants proof that the key can really lock and unlock data. Validate External Key, a beta External Keys endpoint, runs that test:

```
POST /v1/organizations/external_keys/{external_key_id}/validate
```

The call validates an external key config against the customer's KMS, meaning her company's key management service. The check is an encrypt/decrypt roundtrip, so both directions are exercised. Anjali puts her config's ID in place of `{external_key_id}` and sends a `POST`. She then reads `status` in the response, where `"success"` means the roundtrip succeeded and `"failure"` means it failed or timed out.